`jwks.discovery`, `jwks.explicit_url` and `jwks.inline` are the nested blocks that describe signing-key retrieval in the `anthropic_federation_issuer` data source of the Anthropic Terraform provider. The `discovery` block has `discovery_base`, set when the discovery URL differs from `issuer_url`. The `explicit_url` block has `url`, the JWKS (JSON Web Key Set) endpoint. The `inline` block has `keys`, a String holding the inline JWK objects.

```hcl
output "jwks_url" {
  value = data.anthropic_federation_issuer.example.jwks.explicit_url.url
}
```